To let an automated build job manage the company's Claude organization, an engineer at an elevator-maintenance software firm signed in on his laptop, printed the admin token and pasted it into the build system's secrets. The job ran, and later runs came back with 401.

The pasted value came from an interactive `ant auth login`. A token placed in `ANTHROPIC_AUTH_TOKEN` that way is short-lived, and nothing renews it there. That flow suits a person at a shell who can rerun the export or sign in again.

For CI and other non-interactive workloads, the Claude Platform Admin API route is to mint the `org:admin` access token with Workload Identity Federation (WIF) instead of logging in interactively. The job sends the token in the `authorization: Bearer` header. If a service account obtains the token, WIF's permission boundaries define the role that it needs.